`content_block_delta` is the Claude Messages API stream event that carries an incremental piece of content, firing for each token or chunk. Two other events frame it: `content_block_start` announces a new text or `tool_use` block, and `content_block_stop` reports that the block has finished. This TypeScript SDK loop handles all three for a `stream` returned by `client.messages.stream({...})`.

```typescript
for await (const event of stream) {
  if (event.type === "content_block_start") console.log(event.content_block.type);
  if (event.type === "content_block_delta" && event.delta.type === "text_delta") {
    process.stdout.write(event.delta.text);
  }
  if (event.type === "content_block_stop") console.log("\n[block done]");
}
```